`Active matter:` is a line under `## Matter workspaces` in the practice-level CLAUDE.md of the claude-for-legal corporate-legal plugin. The `matter-workspace` skill treats it as the single source of truth for which client matter is active, and there is no separate state file. The `switch` subcommand edits this line. The `none` subcommand sets its value to `none — practice-level context only`, which detaches the user from any matter.